**A quiet endpoint doesn't prove that nothing happened**

Days without a delivery can mean all is well, or that an event was dropped, the endpoint was disabled, or events were skipped while it was disabled. Anthropic reports none of these three. For organization webhooks, a Claude API beta feature, the remedy is to catch up on missed events on a schedule, for example daily. Do it as well following an outage of the endpoint, once you re-enable it, and the first time you add event types to it.